Restoring a vintage motorcycle takes a hobbyist hundreds of messages with a coaching assistant on the Claude API, and by the carburetor rebuild the history is enormous. The developer plans to shave off a sliver of old content very frequently.

Context editing fits the goal: it clears older content from a long conversation on the server. The sliver plan is the part to change. Every clear restarts the prompt cache at the point of the clear, so many tiny clears mean many restarts for little saving. Clearing enough at once makes each restart worth it.

Cleared content may include details that the hobbyist raises again, such as a part chosen early on, so the eval should test recall after a clear. If the conversation uses a message thread, how threads work with context editing needs checking first.